Two developers on a bike-sharing app disagree over lunch. One says that Claude reached through Microsoft Foundry always runs on Microsoft's machines, and the other says every request is simply forwarded to Anthropic's. They are about to deploy a model that sorts rider complaints and want to settle it.

Each describes only half of the picture, because Claude in Microsoft Foundry has two hosting options:

- **Hosted on Azure:** inference runs in an Anthropic-operated service on Azure infrastructure.
- **Hosted on Anthropic:** inference runs in an Anthropic-operated service on Anthropic infrastructure.

Anthropic operates the service in both cases; the infrastructure underneath is what differs. The team picks the option when it configures the deployment, which is the model instance that the app calls through the API. Hosted on Azure is the recommended option for most workloads.